**Q: Command to run the marketing claims check in Anthropic's product-legal plugin?**

Type `/product-legal:marketing-claims-review` and follow it with the marketing copy to be reviewed. The skill's argument hint is `[paste copy, or file path]`, so you can either paste the text directly or supply the path of a file that contains it. For a landing page, the invocation looks like this:

```
/product-legal:marketing-claims-review
[paste landing page copy]
```

The `product-legal` prefix is the name of the Product Counsel plugin in Anthropic's claude-for-legal GitHub repository, and `marketing-claims-review` is the skill inside it that checks copy for claims needing substantiation, reframing or cutting.